**Pooled budgets (Claude apps gateway)**

A pooled budget in the Claude apps gateway is one monthly limit that a whole group spends against. To create one, add `pooled_budget` to the request that sets the group's monthly cap. That request also takes the group's `scope`, `"period": "monthly"`, and `amount`, and this `amount` stays each member's own cap. The fragment below sets a pooled budget of $5,000:

```json
"pooled_budget": {"amount": "500000"}
```